**`case _ if response.stop_reason == "max_tokens"`**

`case _ if response.stop_reason == "max_tokens"` is the first branch of the tool dispatcher in Anthropic's Python orchestration mode example (Claude API, `claude-opus-5-6`). Because it comes before the `Workflow` and `bash` branches and matches any tool name, every `tool_use` block in a response that hit its output limit is skipped. Each skipped call still receives a `tool_result` reading "cut off at max_tokens, so not run" with `is_error` set to true, and the loop then makes its next request.

```python
match block.name:
    case _ if response.stop_reason == "max_tokens":
        output, is_error = "cut off at max_tokens, so not run", True
    case "Workflow":
        output, is_error = run_workflow(
            self.model, block.input.get("subtasks", [])
        )
```